# Design note: where organization policy belongs in Claude Code auto mode

**Context.** Claude Code's auto mode uses a classifier to review tool calls. An administrator has two tools for shaping the result, the `autoMode` settings block and permission rules, and they give different guarantees.

**What `autoMode` is for.** The block tells the classifier which repos, buckets, and domains the organization trusts, which stops it from blocking routine internal operations. Cross-project rules go there too, including organization-wide deny rules.

**Who can write it.** Three scopes feed the classifier. Managed settings distribute trusted infrastructure to all developers. Each developer's `~/.claude/settings.json` holds personal trusted infrastructure. Automation can pass inline JSON through the `--settings` flag or the Agent SDK as a per-invocation override.

**How the scopes merge.** Entries are combined. A developer may add personal entries to `environment`, `allow`, `soft_deny`, and `hard_deny`, but cannot delete what managed settings supply. One consequence needs attention: inside the classifier, allow rules are exceptions to soft block rules. A developer's `allow` entry can therefore override the organization's `soft_deny` entry. The merge is additive and should not be treated as a hard policy boundary.

**Decision.** Actions that must not run go in `permissions.deny` in managed settings. The permissions system comes first and the classifier is a second gate behind it, so a deny rule stops Claude's matching calls before the classifier is consulted. Neither the classifier nor user intent can override such a rule. Use `soft_deny` for limits where a developer's exception is acceptable.